The Quinbook plugin for Claude has write tools, which change data in the quinbook ticketing system, for three areas: the cart, the order lifecycle and contacts. These write tools execute immediately when called. The skills bundled with the plugin require confirming with the user first, before such a write is carried out.